Multiple rounds of follow-up were how Anthropic's reviewers used to draw details out of employees during conflict-of-interest checks. That gathering now falls to Claude, which goes through the employee's form, requests further information where it is needed, and puts forward an outcome. By the time the recommendation reaches the legal team's queue, the analysis is done. This is Anthropic's outside business activity review workflow.